Which identity does a back end use to bill a customer whose only approved scope is the deprecated `org:billing_attribution`? In Linked billing (Claude Platform OAuth, beta), where customers cover a product's Claude usage through their own Claude organization, that approval produces no token belonging to the customer. Billing with a customer's own access token is therefore ruled out, and the `access_token` returned by the code exchange must not be used in that role. One option remains: your back end authenticates as the app's operator service account.